**Making the case for a Claude Fable 5 trial: objections and replies**

An engineering lead proposes a trial of Claude Fable 5 to a director whose teams run Claude Opus 4.8.

**Objection: "Run it on our small tasks first, and we will know."**
Such a test would confirm that Claude Fable 5 is reliable on straightforward work, but trials restricted to simpler workloads tend to undersell it. The model takes on problems that prior models found too complex, too long-running, or too ambiguous, and the teams with the best outcomes aim it at their hardest unsolved ones.

**Objection: "Our specifications are uneven."**
Both ends are covered. With a complex problem that is well specified, Claude Fable 5 is more often correct on the first attempt than Claude Opus 4.8. With a complex, multithreaded request, it performs well when asked to determine the next steps.

**Objection: "Has anyone seen a real difference?"**
Early testers reported that systems which previously took days of iteration were implemented in a single pass.

**Objection: "A week-long project will drift."**
Long-horizon autonomy is one of the gains over Claude Opus 4.8. Claude Fable 5 completes multiday, goal-directed runs with strong instruction retention, and it is particularly effective at end-to-end work that takes a person hours, days, or weeks.

**Objection: "What must we change?"**
Mainly the handling of time. Effort is the setting that trades off intelligence, latency, and cost. At higher effort, a single request on a hard task can run for many minutes, and an autonomous run can extend for hours. Client timeouts, streaming, and user-facing progress indicators need adjusting before the migration.